**RTMS Bot guide: Troubleshooting**

The RTMS Bot guide, `skills/rtms/examples/rtms-bot.md`, belongs to the partner-built Zoom plugin in Anthropic's knowledge-work-plugins GitHub repository. RTMS stands for Real-Time Media Streams, and an RTMS bot is an invisible, read-only service that subscribes to Zoom meeting media over WebSockets. The guide's Troubleshooting part covers four failure modes: the webhook never arrives, the signaling handshake fails, a keep-alive timeout occurs, and the bot reconnects frequently. Each entry gives a symptom followed by a numbered list of solutions.